A freelance illustrator who codes a little has drawn a new character for the Claude desk pet. Along the way she tidied the formatting of a few files and updated a library version. She is about to open a pull request with all of it.

The CONTRIBUTING.md of Anthropic's anthropics/claude-desktop-buddy repository says none of this will be taken. It declines:

- new features, new pets and new screens
- ports to other boards, which should be forks
- refactors, style changes and dependency bumps

Her character is a new pet, the tidying is a style change and the library update is a dependency bump. For borderline changes, the file says that if a contributor is unsure which bucket something falls in, it's likely the one that won't be accepted. The repository is a reference implementation, and its maintainers would rather she fork it and build her version there.